**If I buy a usage bundle, does it take the place of what my Claude plan already includes?**

*I'm worried that once I prepay, every message gets charged to the bundle and I lose my subscription's normal allowance.*

That doesn't happen. A Claude usage bundle, which is a discounted prepayment of usage credits on Pro, Max, Ultra, or Team plans, does not replace your plan's included usage. The included usage works the same as it did before the purchase. Bundle credits apply only after you have exceeded your plan's limits and are using usage credits. The order is therefore fixed: you use your plan's included allowance first, and the bundle balance covers what comes after.